`/scaffold-commerce-agent` is a command in commerce-builder, the Claude Code plugin in Anthropic's anthropics/commerce-agents repository. It works in three stages. It interviews the user about their stack, then plays the resulting plan back to them, and then scaffolds the agent on the repository's reference packages. The result can be a shopping agent, a merchant agent, or both.